"Tell Claude what to do instead of what not to do" is one of the particularly effective techniques for steering output format on current Claude models, including Claude 4.6 and later models and Claude Haiku 4.5. It replaces a prohibition with a description of the result you want. A Markdown example shows the swap:

```text
Instead of: Do not use markdown in your response
Try: Your response should be composed of smoothly flowing prose paragraphs.
```

The second line names the target format directly.